Devon, a desktop support lead at a hospital supplier, gets tickets saying that a tool in the company's Claude Desktop app now behaves differently on members' laptops. He suspects an edit to what the app runs locally and wants to confirm it.

In the Compliance API, GET `/v1/compliance/activities` returns a `claude_desktop_deployment_configuration_updated` activity each time an administrator creates or replaces the Claude Desktop deployment configuration. Its optional `local_execution_settings_changed` array lists, by setting path, the local-execution settings whose value that update added, changed or removed, both organization-wide and per group. Local-execution settings include those that name something on members' machines or decide what may run there without asking. Example paths:

```
inference.credential.command
mcp.localStdioEnabled
mcp.managedServers["<server name>"].toolPolicy
```

Devon learns which setting moved, but not what it was set to, since values are never included.